**Q: Does the C# SDK have a tool runner, or is that something I shouldn't expect in .NET? And what else came with it?**

It has one. The Anthropic C# SDK added a tool runner in version 12.16.0, released on 2026-04-16, and it was introduced as a beta feature. The same release added three things on the API side: the `claude-opus-4-7` model, token budgets and `user_profiles`.

If the tool runner is missing from your project, check the version of the Anthropic package first. Version 12.15.0 (2026-04-14) came out only two days earlier and predates all four additions, so you need 12.16.0 or later to get the beta tool runner or support for `claude-opus-4-7`.